"A change measured on an eval that cannot see its chains has not been measured." On that reasoning, Anthropic's single-agent-loop-kit halts step 4 of its skill, which turns a subagent into a tool, and reports the problem whenever an affected agent chain or an affected row of the "Break map" in `PLAN.md` lacks a task. The person decides about a missing break-map task, but a chain must first get a baseline task that runs it fully and grades its end. The chains involving a given subagent are listed by `chain_coverage.py`:

```bash
python3 <skill folder>/scripts/chain_coverage.py <traces file> .claude/hillclimb/<flow> baseline --exclude <router> --agent <name>
```